Fourteen lessons in 1.5 hr, with no quiz and no completion badge shown in the listing, describes one particular course in Claude Academy's "Learn the products" group. A person browsing that group for material on an AI-native SDLC will find it under the title "The AI-native SDLC playbook".